**Briefing: mailbox-level operations in the Zoom Mail API**

The Zoom plugin for Claude, built by a partner and hosted in Anthropic's knowledge-work-plugins repository, catalogs 41 Zoom Mail API operations on 26 path templates under `/emails/mailboxes/{email}/`. They fall into 10 tags. Messages has 10 operations; Drafts, Labels and Threads have 6 each; Settings.Delegates and Settings.Filters have 4 each; Settings has 2; and History, Mailbox and Messages.Attachments have 1 each. This briefing covers four of the smaller tags.

**Mailbox and History.** Each consists of one GET call. The mailbox profile comes from `/emails/mailboxes/{email}/profile` (`get_mailbox_profile`), and the history of events for a mailbox comes from `/emails/mailboxes/{email}/history` (`list_mailbox_history`).

**Settings.** Both operations concern the vacation response setting at `/emails/mailboxes/{email}/settings/vacation`. GET reads it and PUT updates it. The two operation IDs differ in more than the verb: reading is `get_mail_vacation_response_setting`, with "mail", while updating is `update_mailbox_vacation_response_setting`, with "mailbox".

**Settings.Delegates.** A delegate is someone granted access on the mailbox, identified in the path by `{delegateEmail}`.

| Method | Path after `/emails/mailboxes/{email}` | Operation ID |
|---|---|---|
| GET | `/settings/delegates` | `list_mailbox_delegates` |
| POST | `/settings/delegates` | `grant_mailbox_delegate` |
| GET | `/settings/delegates/{delegateEmail}` | `get_mailbox_delegate` |
| DELETE | `/settings/delegates/{delegateEmail}` | `revoke_mailbox_delegate` |

Granting new access is a POST to the collection path, and revoking existing access is a DELETE on the path of the individual delegate.